**If I send a system message halfway through a Managed Agents session on Bedrock, does it overwrite my system prompt?**

No, it is added to the session. The Send Events response on Amazon Bedrock (beta, `POST /anthropic/v1/sessions/{session_id}/events`) reports it as a `BetaManagedAgentsBedrockSystemMessageEvent`, a mid-conversation system message whose system-role content is appended to the session as a `role: "system"` turn. The top-level system prompt is not replaced, and the new context applies to the accompanying turn and all later ones.

Three limits apply when sending one. A request can hold at most one system message. It must be the final event and come right after the `user.message`, `user.tool_result` or `user.custom_tool_result` it accompanies. It works only on models that accept mid-conversation system messages.